`items.resources.file` is the nested schema for a file attachment in the Anthropic Terraform provider's `anthropic_beta_deployments` data source. It has two read-only string attributes. `file_id` holds the ID of a previously uploaded file, and `mount_path` holds the path at which the file is mounted in the container. The default mount path includes the file's own ID:

```
/mnt/session/uploads/<file_id>
```